Pasteapp, the Claude marketplace plugin that acts as a local MCP server bridge for Paste, has a Tools heading in its listing with a single entry under it. That entry is the tool `paste_status`, and no other tool is named in the listing for the plugin.

```
paste_status
```